One blended score for a Claude API application's output is harder to reproduce and calibrate than separate scores, and it does not diagnose which property went wrong. Splitting it into independent metrics such as `{correct, formatted, concise}` improves all three points: a drop shows up under correctness, formatting or concision specifically. If a model does the scoring, each property preferably gets a judge call of its own. Graders built this way use atomic checks in place of holistic scores.